Anthropic Human Review, or Human Review for short, allows a small, specialized team at Anthropic to look at the findings of automated safety monitoring, the systems that search for patterns of misuse across many requests. The team can do this only while Human Review is on. In a workspace that uses Enterprise Frontier Safeguards (EFS), a beta offering that writes encrypted prompts and responses to storage you own, Anthropic Human Review is always off.